**Briefing: new actions and a model change in the browser-use-demo**

The browser-use-demo is a containerized reference implementation for browser automation with Claude using Playwright, published in the anthropics/claude-quickstarts GitHub repository. Its CHANGELOG.md carries the title "Modifications to Microsoft Playwright Source" and exists to track all modifications to files derived from or inspired by Microsoft Playwright's code. It covers `browser_dom_script.js`, `browser_element_script.js` and `tools/browser.py`. The changes below all concern `tools/browser.py`.

**Two actions arrived on 12/19/25.** Each one uses a Playwright API:

- `hover` relies on `mouse.move()` to move the cursor with no click. It is useful for revealing tooltips or dropdown menus and for triggering hover states.
- `execute_js` relies on `page.evaluate()` to execute JavaScript code in the page context, and it returns the result of the last expression.

**The `find` action changed models on 9/29/26.** It had been set to `claude-3-5-sonnet-20241022`, which is retired and returns 404, and it was moved to `claude-sonnet-5-5`. The 404 error had been swallowed rather than surfaced. The action's `messages.create()` call had another hidden failure, fixed on the same date: it passed a `temperature` argument that `anthropic` SDK 1.0 and later no longer accepts, and the resulting `TypeError` was swallowed too, so `find` always fell back to plain text search.